A support team lead named Dev has four requests piling up: a one-page summary of headline numbers for the directors, a report made from last week's query results that he can pass around, a snapshot of his team's ticket queue, and several charts that filter together. He wonders whether one tool covers them all. The build-dashboard skill in the `data` plugin of Anthropic's anthropics/knowledge-work-plugins repository lists these same four uses. It is meant for creating an executive overview with KPI cards (boxes that each show one key performance indicator), turning query results into a shareable self-contained report, building a team monitoring snapshot, and putting multiple charts with filters into one file that opens in a browser. Dev can run `/build-dashboard` with a description of each, and the output in every case is an interactive HTML file.